**Q: As an architect, I want to know how Jamf divides work between the seat-based Claude product and API access. Where does it draw the line?**

A: Anthropic's case study describes Jamf's architecture as split by design. Claude Enterprise handles broad employee knowledge work through a governed interface. Claude on Amazon Bedrock, a platform for building generative AI applications and agents at production scale, handles developer-controlled API access for embedded workflows that don't need a human at every step. Pricing supports the same division: usage-based pricing suited Jamf's engineering-driven workloads, where per-seat licenses don't make economic sense.